The system prompt and user messages in Claude Managed Agents (beta) are no place for API keys. A key put there as a workaround persists in the session's event history. Store the key in a vault, the credential store that Anthropic manages, or, when vault credentials don't fit, register a custom tool so that your orchestrator holds the key and makes the call itself.